**So I added my Claude Code Telegram bot to our group chat, and I'd love it to read everything, not just when someone tags it. I flipped `requireMention` to false in access.json and... nothing. What am I missing?**

Telegram's privacy mode is still on. In a group entry of the Telegram plugin's `access.json`, `requireMention: true` (the default) has the bot respond only to @mentions and replies. Changing it to `false` needs a second step, which is disabling the bot's privacy mode through BotFather.

Privacy mode is a server-side filter, enabled by default for Telegram bots, that delivers only @mentions and replies from groups. Until you turn it off, Telegram never sends the other messages, whatever your local config says. Message @BotFather, send `/setprivacy`, pick your bot and choose **Disable**.

```jsonc
"-1001654782309": {
  "requireMention": false,
  "allowFrom": []
}
```